**`duration` in `wait` and `hold_key`**

`wait` and `hold_key`, two members of the browser toolset, take a `duration` in their `input`. The Anthropic Python SDK validates the types in a member's `input` and does not validate the values, so a correctly typed but very long duration reaches your driver as is. When the requested `duration` is longer than the driver supports, raise `ToolError`, which is imported from `anthropic.tools`.